A sports-trivia app generates quiz questions with Claude Opus 5.5. An editor asks for a round about matches played in August 2026, and the developer has to decide whether the model can be trusted to write it from memory.

The dates say no. Claude Opus 5.5 (`claude-opus-5-5`) has a reliable knowledge cutoff of June 2026, meaning the date through which the model's knowledge is most extensive and reliable. Its training data cutoff is also June 2026. Both fall before the model's release on September 22, 2026, so the release date is the wrong marker for what it knows.

For the August round, the developer should put the match results into the prompt and have Opus 5.5 write questions from that text. June 2026 makes a practical boundary in the app for deciding when to supply facts.